Two friends at different companies both connect Claude to Darwinbox, their HR platform. One can work with expenses, while the other finds no expense tools and wonders whether something is broken. A difference like this can be expected. The tools available through the Darwinbox MCP server depend on two things the user's organization controls: the Darwinbox modules it has enabled, and the tool visibility configuration it has enabled for that user. The marketplace listing names areas such as Leave, Attendance, Recruitment, Expenses and Helpdesk, but a given person's tool set follows those organizational settings. The missing expense tools may therefore reflect the second friend's modules or visibility configuration.